A team runs a pull-request review bot in C# and moves it from Claude Opus 5 to Claude Opus 5.6 by changing the model ID alone. They want the bot to reason at the same level setting as before and wonder which knob governs it, since the requests never specified one.

The control in the Anthropic C# SDK is `OutputConfig.Effort`, which sets thinking depth on Claude Opus 5.6, Claude Sonnet 5.6 and Claude Opus 5.5. The defaults differ across this move: those three models default to `medium`, whereas Claude Opus 5 defaults to `high`. A request with no effort value therefore went from `high` to `medium`. To keep the earlier level, the team sets `OutputConfig.Effort` to `high` explicitly. A token budget for thinking is no substitute, because these three models return a 400 for one.